**Q: We're weighing cheap subagents with a stronger model making the final call. How did that pattern do on cost and accuracy?**

The Claude Cookbook's cost-optimization guide for the Claude API (August 9, 2026) tested it as subagent routing, with Haiku subagents and Sonnet deciding, on a 10-claim adjudication eval. At about $0.019 per task it was the cheapest interactive configuration measured. It also scored 9/10 in both trials, missing the same claim (CLM-003) each time, which left it one short of the 10/10 bar. The guide's explanation is that compressing the manual into a ruleset makes edge-case judgments difficult. For comparison, medium-effort Sonnet with an explicit cache breakpoint on the system block held 10/10 at about $0.022 per task.